**Q: Claude takes forever to answer in our company search project. Is it broken?**

Not necessarily. Slow responses in Claude's enterprise search project ("Ask Your Org," on Team and Enterprise plans) have three possible causes: searching across many large data sources takes time, there may be network connectivity issues, or the connected services may be under high load.

You can try three things:

- Narrow the scope of your search.
- Search one tool at a time, for example only Slack or only Google Drive.
- Be more specific about what you're looking for.

As an example, "Search Slack for discussions about the Q4 product launch" names a single tool and a single topic, while "Find information about the product launch" leaves the scope open.